Kwame joined a media agency as head of security on Monday. Staff have used Claude Enterprise for months, nobody knows how many agents exist, and he wants a first picture of oversharing this week, with causes rather than a pile of alerts.

Opsin's Claude Compliance API integration provides AI risk and agent governance for Claude Enterprise. It surfaces data oversharing, risky user behavior, and agent sprawl within 24 hours. It uses a context graph that connects identity, data, and model, which supports root-cause remediation.

Kwame's first step is to find the organization's Primary Owner, because only that person can enable the Compliance API, from Organization settings > API. The Primary Owner can create an access key covering every linked organization, while an Owner can create one limited to their own. With the key in hand, Kwame follows the Opsin setup guide to connect the instance.